The pypdf split example in Anthropic's `pdf` skill (`skills/pdf/SKILL.md`, anthropics/skills) breaks a PDF into single-page files. It loops with `enumerate(reader.pages)`, creates a new `PdfWriter()` for each page, adds that one page, and writes it to its own file named `f"page_{i+1}.pdf"`.

```python
from pypdf import PdfReader, PdfWriter

reader = PdfReader("input.pdf")
for i, page in enumerate(reader.pages):
    writer = PdfWriter()
    writer.add_page(page)
    with open(f"page_{i+1}.pdf", "wb") as output:
        writer.write(output)
```